**Q: I heard that Claude Code lets you choose where auto-memory is stored, and that memory files carry dates. Is that right?**

Yes on both counts, and the features arrived in consecutive releases. Claude Code 2.1.74 added the `autoMemoryDirectory` setting, which configures a custom directory for auto-memory storage. Claude Code 2.1.75 then added last-modified timestamps to memory files. According to the changelog, the timestamps help Claude reason about which memories are fresh and which are stale. In short, the 2.1.74 setting controls where auto-memory lives, and the 2.1.75 timestamps record when each memory file last changed.